**Worked example: one company's VAT ID in Claude Console, at sign-up and afterward**

Marta is setting up a Claude Console organization for her company and has its VAT (value-added tax) ID at hand. During sign-up she fills in the company's address information. The address is eligible for tax purposes, so a field for a tax or VAT ID appears on the form. She types the ID into that field, and because she has entered it correctly, she can proceed with the sign-up.

Some months later the company needs a different VAT ID on the organization. The organization already exists, so Marta uses its settings:

1. She logs in to her API Console account, which is her Claude Console login.
2. She goes to the Organization page.
3. She replaces the old VAT ID with the new one.
4. She clicks "Save changes".

Had Marta skipped the ID at sign-up, the same four steps would have let her add it for the first time, with the third step being an entry and not a modification.

A colleague then asks her what decides the company's tax jurisdiction, that is, the place whose tax rules apply to the organization. Marta answers that for a Claude Console organization the billing address determines the tax jurisdiction. To confirm which jurisdiction applies, the colleague should look at the billing address that the organization has on file.